A developer at a shipping firm has inherited an agent with many fixed functions, some of them vaguely documented, and their descriptions eat into the context window. She is looking for another way to give the agent capabilities. Agent Skills, folders of instructions and resources that agents load on demand, can include scripts that serve as tools.

Anthropic made the case for this in its January 22, 2026 article on Agent Skills. It argued that traditional tools have three problems: some have poorly written instructions, the model can't always modify or extend them, and they often bloat the context window. Code, in Anthropic's view, is self-documenting, is modifiable, and doesn't need to be in context at all times. The open specification provides an optional `scripts/` folder for a skill's executable code.